Suppose a session in a Claude Code self-hosted environment combines two github.com repositories with one on GitHub Enterprise Server. If its runner routes git through Anthropic, none of the three is served, the session doesn't start, and the log shows a `[runner:warn]` line containing `the server withheld Anthropic-managed git for this session`. Any git host other than github.com has this effect. The remedy is to run the environment's runners without the Anthropic git proxy, that is, without `--use-anthropic-git-proxy`. Self-hosted environments are in public beta on Team and Enterprise plans.